A market-research startup wants its agent to look up competitors' public pages. The developer hosts the agent server himself and has begun drafting firewall rules that would let it reach arbitrary websites. In testing, the agent doesn't search or read pages at all.

Self-hosted Claude Managed Agents has web search and web fetch tools for this job, and both are off until they are turned on in the server's settings. That setting is the first thing for him to change.

The broad firewall rules aren't needed for these tools. Where the inference provider (the service that answers the server's model calls) offers web search and web fetch, the provider runs them. The server makes no connection of its own for either tool. He should confirm that his inference provider offers the two tools, turn them on in the server's settings, and drop the draft rules.